**Why an MCP server declaration contains no token**

Look at how an agent declares a Model Context Protocol (MCP) server in Claude Managed Agents (beta) and you find a type, a name and a URL, but no authentication token. The omission is deliberate. Agent definitions are meant for reuse, so secrets are kept out of them, and two sessions of the same agent can authenticate differently. The credentials arrive one step later, at session creation, through a reference to a vault, a collection of credentials registered in advance.